**Safe surfaces for reviewing eval inputs**

The safe surfaces for showing a Claude app's eval inputs are markdown and the report builder of the `/claude-api build-eval` workflow. The report builder is the one HTML option, because it escapes, sanitizes and sandboxes case text. A page hand-written for the occasion is not on the list. Inputs come from transcripts, tickets and logs, which makes their text untrusted, and interpolating such text into self-authored HTML is how a `<script>` in a support ticket ends up running in the reviewer's browser.